**`ClearAt` enum not found. New location?**

*PHP, beta messages, just upgraded. A Ruby answer would help my teammate too.*

It now sits under the beta system message class, which is the only message class that has the clear-at field in the Claude SDKs for PHP and Ruby at API version `2026-10-21`.

| SDK | Old name | New name |
| --- | --- | --- |
| PHP | `BetaMessageParam\ClearAt` | `BetaSystemMessageParam\ClearAt` |
| Ruby v2 | `BetaMessageParam::ClearAt` | `BetaSystemMessageParam::ClearAt` |

For your imports, PHP's beta message classes are in `Anthropic\Beta\Messages`. Your teammate will find the Ruby constant under `Anthropic::Beta`, so the full name is `Anthropic::Beta::BetaSystemMessageParam::ClearAt`. Update each reference to the old name.